A litigation manager likes tidy files and is tempted to rewrite the running timeline of a two-year-old case into something shorter. Before she does, she asks how the timeline gets built and whether it is hers to rework.

The timeline is `history.md`, the event log kept in each matter's folder by the Litigation Counsel Plugin (`litigation-legal` in the anthropics/claude-for-legal GitHub repository). Three commands contribute to it. `/matter-intake` seeds the file, and both `/matter-update` and `/matter-close` append to it.

She should leave the existing text alone. The plugin's `matters/_README.md` describes the file as "Append-only in practice — treat past entries as record." Anything new, including a correction to an earlier entry, goes in as an additional entry. If she wants to revise the team's theory or posture notes, the file open to direct editing for that purpose is `matter.md`, in the same folder.